A nightly check for a comic-script assistant is meant to record which fields the Claude API actually sent. It labels a field "absent" whenever the value is `None`, and the author doubts the label on `stop_sequence`.

The doubt is justified. In the Anthropic Python SDK, a documented response field reads as `None` in two cases: the API returned `null`, or the API left the field out. The value alone can't separate them. Looking for the field's name in `response.model_fields_set` can.

```python
from anthropic import Anthropic

client = Anthropic()

response = client.messages.create(
    model="claude-opus-5-6",
    max_tokens=1024,
    messages=[{"role": "user", "content": "Write a caption for panel one."}],
)
if response.stop_sequence is None:
    if "stop_sequence" not in response.model_fields_set:
        print("absent")
    else:
        print("null")
```

A name missing from `model_fields_set` means the field wasn't in the response. A name that is present, paired with a `None` value, means the API sent `null`.